**Finding the quote and the document behind a plain text citation**

To show users which passage backs a claim and where it came from, an app using Claude API citations reads two fields on each citation. The quoted passage is in `cited_text`. The document's name is in `document_title`, which matches whatever the developer supplied as `title` on the document block. When the document was sent as plain text, the citation object holding these fields is marked `"type": "char_location"`.

```json
{
  "type": "char_location",
  "cited_text": "Points expire 12 months after they are earned. ",
  "document_title": "Loyalty Program Details"
}
```